Step 1 of the Zoom plugin's upgrade checklist for the Flutter Video SDK reads: "Compare wrapper version metadata and changelog with actual package content." The wrapper is the Flutter wrapper, so the step sets what its version metadata and changelog say against what the package really holds. The checklist has five steps and appears on the plugin's Version Drift troubleshooting page in the GitHub repository anthropics/knowledge-work-plugins.